A real-estate startup has an agent that copies property listings into an old desktop database for hours at a time. The conversation keeps every screen capture, so requests grow with each step.

In Claude's computer use tool, a screenshot adds roughly 1,000–1,800 input tokens. The API also limits the image count and the size of a request, so a long agent loop has to shorten its history before reaching either limit.

The method depends on the model. On models with preserved thinking, the startup should use on-demand compaction, which is in beta. Pruning, meaning the removal of older screenshots, should be avoided on those models because it invalidates the thinking that comes later in the history. On other models, pruning older screenshots is the recommended way to keep the history short.